A developer's test harness for a podcast show-notes generator shuffles its Claude API sample requests and alternates reasoning depth from one call to the next. One setting appears much cheaper, yet it also shows far more cache reads, so the saving may be an accident of ordering.

Run order matters in an effort sweep, the comparison of identical requests at different values of `output_config.effort`. The harness should complete every sample request at one setting before starting the next setting, and send the requests in a stable order each time. That makes cache reads comparable across settings.

After the rerun, he should check the cache meters again. If they still differ materially between settings, his report should say so and weight the comparison toward output-side cost instead of relying on total cost alone.